`sshHostSandboxUnavailable` set to `refuse` doesn't stop Claude Desktop SSH sessions when the configuration asks for no sandbox. That is the case where `allowedEgressHosts` contains `*` and `allowedWorkspaceFolders` is unset. On a device whose only configuration is the local configuration file, an unset `allowedEgressHosts` doesn't turn on the sandbox by itself either. Both keys reach well beyond SSH, so administrators should read what each one affects before changing it.